**Q: I'm putting together slides for leadership and would love a couple of concrete customer results. What have Delivery Hero and Shopify seen with Claude Code?**

Anthropic's October 27, 2026 article on managing Claude Code costs and ROI on Google Cloud cites both. At Delivery Hero, a team overhauled a design system across 100 UI components, and Claude Code did in minutes what would normally take a week of an engineer's time.

At Shopify, the article reported that engineers built faster with Claude Code and that non-engineers were building internal tools in minutes instead of days. Anthropic's reading was that Claude Code was expanding who could build at Shopify, not just speeding up people who were already building.